Not every MCP tool can be called anonymously. When an agent running in Claude Managed Agents, which is in beta, depends on MCP tools that need authentication, its session gets OAuth credentials from a vault where they were stored. Keeping those tokens refreshed is Anthropic's job, so the developer does not handle it. The developer points the session at the vault while creating it, using `vault_ids` (Java `vaultIds`, PHP `vaultIDs`, C# `VaultIds`, Go `VaultIDs`).